`web_search_20250305`, `web_search_20260209` and `web_search_20260318` are the three versions of the web search tool on Claude Platform. The first provides basic web search. The second introduces dynamic filtering, in which Claude writes and runs code to filter search results before they enter the context window; this feature needs Claude 4.6 or a later model, or Claude Mythos Preview. The third, `web_search_20260318`, adds response inclusion control for agentic workflows.